# Decision guide: wait, retry, enable credits, or turn the task back on

When a cloud scheduled task in Claude Code (research preview; Pro, Max, Ultra, Team, and Enterprise plans) doesn't start, the right response depends on what stopped it.

| Cause | What happens | Response |
| :- | :- | :- |
| More than 100 scheduled runs in an hour on your account, one-off runs included | The run waits until the limit resets | Wait |
| More than 100 per hour on your account of **Run now** and setting a one-off task to run again | The action fails | Retry after the reset |
| More than 100 API fires per hour on your account, counted separately from **Run now** | The fire fails | Retry after the reset |
| Subscription usage limit reached without usage credits | Additional runs are rejected | Wait for the usage window to reset, or turn on usage credits |
| Subscription paused | Tasks are on hold | Turn them back on once the subscription is active |

A per-task limit of 30 per hour also covers **Run now**, API fires, and setting a one-off task to run again.

Usage credits help with the subscription limit: an organization that has them on can keep running scheduled tasks on metered overage. They don't lift the hourly limits, which are separate from subscription usage and have no overage. Turn credits on at claude.ai/settings/usage. On Team and Enterprise plans, an admin does so for the organization at claude.ai/admin-settings/usage.

Reactivating a paused subscription isn't enough by itself. The tasks that were put on hold need you to turn them on again.